A platform engineer at a logistics firm rebuilds the image for her team's agent sandboxes. To match other internal tooling, she sets the build to an older command-line release, and every new pod comes up with a worker that refuses to start.

She is running self-hosted sandboxes for Claude Managed Agents on Kubernetes, installed with the `cma-sandboxes` Helm chart, which runs one gVisor pod per session. The worker in that setup needs the `ant` CLI at version 1.32.0 or later. An image built with an `ANT_VERSION` older than 1.32.0 still gets built, but its worker refuses to start. Her fix is to rebuild the image with `ANT_VERSION` at 1.32.0 or a later release.